Volunteers at a small museum photograph objects from the storeroom, and a developer wants each photo matched against a very long typed accession ledger. The first prototype captions photos with one service, chops the ledger into pieces, and stitches the results together.

Claude Haiku 5.5 (`claude-haiku-5-5` on the Claude API) can handle both kinds of material directly, because it accepts text and images as input. Its context window, the amount of content that it can work with in a request, is 1M tokens, so the ledger can travel with the photos as long as everything fits within that size.

Two limits shape the design. Claude Haiku 5.5 produces text only, so it can write a catalog entry but will not return a picture. Its max output on the synchronous Messages API is 128K tokens.